PKCE (Proof Key for Code Exchange) with `S256` is required in Sign in with Claude, the beta Claude Platform feature. The back end creates a random code verifier and computes its `S256` hash, called the code challenge. The authorization URL carries that hash as `code_challenge`, together with `code_challenge_method=S256`. The verifier stays out of the URL and is sent later, in the code exchange. In Python:

```python
import secrets
from authlib.oauth2.rfc7636 import create_s256_code_challenge

code_verifier = secrets.token_urlsafe(64)
code_challenge = create_s256_code_challenge(code_verifier)
```